**Getting a graded moderation verdict from the Claude API**

To learn how risky a user comment is, and not just whether it breaks a rule, send Claude the comment, your list of prohibited content categories, and directions for scoring risk from 0 (no risk) to 3 (high risk). Request JSON with a numeric `risk_level`, a `categories` list naming what was violated, and an `explanation` that appears only above level 0. Anthropic's Python example packages this pattern as `assess_risk_level`, running on `claude-haiku-4-5-20251001`. After parsing the reply into a dictionary named `assessment`, the function reads the three fields:

```python
risk_level = assessment["risk_level"]
violated_categories = assessment["categories"]
explanation = assessment.get("explanation")
```